`propagation.HeaderCarrier(req.Header)` wraps a request's headers so that OpenTelemetry for Go can write trace context into them. It is used when calling the Claude API without the Anthropic SDK, whether over raw HTTP or through another client. Passed to `Inject` together with `ctx`, it receives the active span's trace context, which connects API spans to the application's trace:

```go
propagation.TraceContext{}.Inject(ctx, propagation.HeaderCarrier(req.Header))
```